A legal operations manager wants to know which files Claude looks at when someone on his team asks to adjust their saved settings, so that he can check what is stored there.

In the corporate-legal plugin of Anthropic's claude-for-legal repository, the `/corporate-legal:customize` skill changes a single item in a lawyer's practice profile. Its first instruction to Claude is to read the existing configuration, which lives in two files. One is the plugin's own config, and the other is the shared company profile, which sits one directory level up:

```
~/.claude/plugins/config/claude-for-legal/corporate-legal/CLAUDE.md
~/.claude/plugins/config/claude-for-legal/company-profile.md
```

After reading them, Claude is to show the user what is in the profile with its current values, and then ask what should be adjusted.